**Finding out which agent triggered a hook**

A programmatic hook in the Claude Agent SDK is a callback passed to `query()`, and it may be triggered from within a subagent, so the callback sometimes needs to know where an event came from. That information travels in the callback's first argument, the hook input, whose type is `HookInput` in both Python and TypeScript. Two fields on it identify the agent that fired the hook: `agent_id` and `agent_type`.

```python
async def check_origin(input_data, tool_use_id, context):
    fired_by = input_data.get("agent_id")
    kind = input_data.get("agent_type")
    return {}
```